**Briefing: the macOS Video SDK package as recorded by the Zoom plugin for Claude**

The Zoom plugin is a partner-built Claude plugin for planning, building and debugging Zoom integrations. It lives under `partner-built/zoom-plugin` in the anthropics/knowledge-work-plugins repository on GitHub. Among its Video SDK materials is a macOS reference file, `versioning-and-compatibility.md`, which records which package was examined and what a developer should watch for in it.

*Package examined.* Under the heading "Package evidence", the reference names the SDK archive as `zoom-video-sdk-macos-2.5.0.zip`. The version file inside that archive reads `v2.5.0 (75746)`.

*Changelog location.* The release notes are not part of the download. According to the reference, changelog details for the Zoom Video SDK for macOS are hosted externally, and the package supplies only pointer links to them. The reference mentions this twice: once as package evidence, where it says the changelog link is external to the package contents, and again in its list of "Contradictions or drift to watch". A developer who has only unzipped the archive holds the links but not the changelog text.

*Bundle contents.* The other item on the drift list concerns framework bundles, the packaged libraries that a macOS app links against. The reference warns that large bundles may include unrelated symbols, meaning names exposed by the framework that have nothing to do with the integration being built. Its advice for an app using the SDK is to "keep your surface area minimal."